`created_at[gt]` filters `GET /v1/organizations/plugins`, the list call of the Claude Enterprise Plugins API, by creation time, but it is not a reliable detector of newly listed plugins. A plugin might enter the list carrying a `created_at` earlier than the moment you last listed, and a filter set to that moment would skip it. Fetch the full list instead and compare its `id` values with the ones from your earlier list.